Oluwaseun, a financial analyst, pays for Claude Max on the web. A former colleague sent him a few months of Claude Pro as a thank-you, which is a step below what he has. He considered ignoring it, unsure what a smaller plan could do for him.

The present still has value. When a Max subscriber on the web redeems a Claude gift subscription for a lower tier, the gift value is converted to account credit, and that credit is applied automatically to future invoices. He doesn't have to apply it by hand. To claim it, he signs in on the web and enters the gift code at claude.ai/gift/redeem, or uses "Redeem your gift" in the email. The gift expires 365 days after its purchase date.